**My script tags a project right after it's created, using the Claude Admin API, and sometimes gets a 404. I assumed the SDK would retry that for me. Doesn't it?**

It doesn't. With the project tags beta (beta header `ce-project-tags-2026-10-09`), a request for a project created moments ago can return `404` for a short time, and the SDK does not retry that error. Your own code has to send the request again.

Keep the retry narrow, applying it only to projects that were just created. Don't retry any other `404` error for a project. In those cases the Admin API can't find the project, and the step to take is checking the ID.